**My tool schemas use `nullable: true`, and Claude Opus 5.6 returns a 400. How do I mark a field as nullable now?**

With structured outputs or strict tool use, Claude Opus 5.6 rejects most keywords that aren't part of JSON Schema with a 400 error. Strip those keywords out, and express `nullable` as an `anyOf` holding the original schema plus the null type. A nullable string field becomes:

```json
{"anyOf": [{"type": "string"}, {"type": "null"}]}
```

Timing matters for tools. Claude Opus 5.6 expects append-only conversations and checks that the tools before a returned thinking block haven't changed, so altering a tool's schema counts as an edit. Where you can, introduce the corrected schema in new conversations.